**Q: I'm moving from a Ruby codebase to a TypeScript one, both using Claude. Will I have to relearn all the error names?**

Only the prefix changes for the per-status and network classes. The Anthropic Ruby, TypeScript and Python SDKs share these `...Error` names:

| Failure | Class |
|---|---|
| 400 | `BadRequestError` |
| 401 | `AuthenticationError` |
| 403 | `PermissionDeniedError` |
| 404 | `NotFoundError` |
| 422 | `UnprocessableEntityError` |
| 429 | `RateLimitError` |
| >=500 | `InternalServerError` |
| network | `APIConnectionError` |

Ruby puts `Anthropic::Errors::` in front, TypeScript uses `Anthropic.`, and Python uses lowercase `anthropic.`. A 403 from the Claude API is therefore `Anthropic::Errors::PermissionDeniedError` in your old code and `Anthropic.PermissionDeniedError` in the new code. The base classes do differ: Ruby has both `APIStatusError` and `APIError`, while TypeScript has only `APIError`.